**Several rows in our Claude spend export just say "Private project". I assumed private names were hidden everywhere. Is that right?**

Only partly. On Claude Enterprise, the Spend by tag page (Organization settings > Spend > Usage > Spend by tag) and its CSV export both replace the names of private projects with "Private project". That masking doesn't extend to every reporting tool. For classic projects, the Analytics dashboard, the Analytics API and the Compliance API still display the real names. Projects on the new version of projects, which is in beta, follow a broader rule on the Spend by tag page: they appear as "Private project" unless your whole organization can open them.